**My SSE parser chokes on streamed Claude responses from Bedrock's `bedrock-runtime` endpoint. Isn't all Claude streaming SSE?**

No. Amazon Bedrock has two endpoints for Claude, and they encode streams differently. The `bedrock-runtime` endpoint serves Claude models through the `InvokeModel` and `Converse` APIs and uses AWS event-stream encoding, which is a different format from server-sent events (SSE).

SSE streaming belongs to the other endpoint, `bedrock-mantle`, whose offering is called Claude in Amazon Bedrock. It uses the Messages API at `/anthropic/v1/messages`.

If you stay on `bedrock-runtime`, your code has to handle AWS event-stream encoding. If you want the Messages API with SSE, check whether the model you need is among those available on `bedrock-mantle`.